A ski resort's backend is written in Go, and its snow-report agent runs only a few times each morning. The engineer has a webhook for `session.status_run_started` and now wants to collect waiting jobs, stop when none remain, and not tie that work to the HTTP request.

In a Claude Managed Agents self-hosted sandbox, where the resort's worker executes the tools, the Go SDK's work poller claims items from the queue:

```go
poller := environments.NewWorkPoller(ctx, client, environments.WorkPollerOptions{
    EnvironmentID:      environmentID,
    EnvironmentKey:     environmentKey,
    BlockMs:            param.Null[int64](),
    ReclaimOlderThanMs: param.NewOpt[int64](2000),
    Drain:              true,
    AutoStop:           param.NewOpt(false),
})
```

A null `BlockMs` means non-blocking, and `Drain: true` stops at an empty queue. `AutoStop` is false because `worker.HandleItem`, called for each `poller.Next()` item, force-stops the item. Run all of this in a goroutine off `context.Background()`, since a session run outlives the webhook delivery timeout, and keep the process up until it finishes.